# Decision guide: which command does this Claude Code sign-in message want?

Many Claude Code sign-in messages include their own recovery command. Three commands come up: `/login`, `/remote-control` and `claude auth logout`. Choose by the text in front of you.

**Run `/login` alone** when the message is one of these:

- `OAuth token refresh failed — run /login to re-authenticate`
- `JWT refresh failed: no OAuth token — run /login`
- `OAuth token unavailable — run /login to restore Remote Control`

**Run `/login` first and `/remote-control` second** for these two, which spell out the order:

- `Claude.ai login was rejected — run /login, then /remote-control`
- `Signed out of Claude — run /login, then /remote-control`

**Run `/remote-control` alone** for `Trusted devices now required — run /remote-control to start a new session`. An organization can require Trusted Devices for Remote Control, and this message asks you to open a new session.

**Run `claude auth logout`** when you read `Your account or API key may still be in the config file. Run claude auth logout.` This authentication error is about removing a credential, since it cautions that the account or key could remain in the config file.

**Look at policy when no command is named.** `Remote Control is disabled by your organization's policy` and `Remote Control was turned off by your organization's policy` report that the organization's policy blocks Remote Control. `Your organization requires Trusted Devices for Remote Control, but this device is not enrolled` reports that the Trusted Devices requirement applies and your device hasn't been enrolled.